A trend-spotting tool for furniture designers has its agent read whichever blogs and shops turn out to be relevant, so nobody can write down the sites beforehand. A Claude Managed Agents environment with `limited` networking lets `web_search` and `web_fetch` reach only the hosts in `allowed_hosts`, which suits a known list and fails this job. The other networking mode is `unrestricted`, the alternative for cases where the sites can't be listed in advance.

Its reach is wider than the two web tools. `unrestricted` gives the whole sandbox full egress, meaning outbound network access. The developer building the tool should offer this mode to the person it's for along with that warning and leave the choice to them. If they accept, secrets and sensitive files should be kept out of the sandbox.